**`claude plugin marketplace add` and impersonating names**

The Claude Code command `claude plugin marketplace add` refuses any plugin marketplace name that impersonates an official Anthropic marketplace. The error it returns is:

```text
Marketplace name impersonates an official Anthropic/Claude marketplace
```

If you publish the marketplace, change its name in your `marketplace.json` to one that doesn't look official.